**A webinar's timeline in Zoom Meetings API calls**

The webinar operations catalogued by the partner-built Zoom plugin in Anthropic's knowledge-work-plugins repository can be arranged by the stage of the event they concern. Paths are relative to `https://api.zoom.us/v2`.

*Preparation.* A user's webinar templates are listed with `GET /users/{userId}/webinar_templates` (`listWebinarTemplates`), and a new template is made with POST on that path (`webinarTemplateCreate`).

*Branding.* `GET /webinars/{webinarId}/branding` (`getWebinarBranding`) shows the session branding. Three elements are managed beneath it. At `name_tags`, POST creates and DELETE deletes, and PATCH at `name_tags/{nameTagId}` updates a tag. At `virtual_backgrounds`, POST uploads, PATCH sets the default and DELETE deletes. At `wallpaper`, POST uploads and DELETE deletes.

*Tokens.* Three GET endpoints under `/webinars/{webinarId}/jointoken/` issue tokens: `live_streaming` gives a join token for live streaming, `local_recording` a join token for local recording, and `local_archiving` an archive token for local archiving. The webinar's token is a separate call, `GET /webinars/{webinarId}/token` (`webinarToken`).

*Live.* A message in a live webinar's chat is deleted under the `/live_webinars` prefix, with the operation `deleteWebinarChatMessageById`:

```
DELETE /live_webinars/{webinarId}/chat/messages/{messageId}
```

*Past.* Data about a past webinar is read with GET under `/past_webinars/{webinarId}`. The `/participants` path lists participants (`listWebinarParticipants`) and `/absentees` gets absentees (`webinarAbsentees`). Poll results come from `/polls` (`listPastWebinarPollResults`), Q&As from `/qa` (`listPastWebinarQA`), and past webinar instances from `/instances` (`pastWebinars`).